A research editor is writing instructions for Claude about a job that does not go the same way every time. What should happen next depends on what kind of request came in, so a single straight list of steps does not describe it.

For this kind of task, the skill-creator skill in Anthropic's anthropics/financial-services repository recommends a conditional workflow. Its workflow patterns reference, workflows.md, says: "For tasks with branching logic, guide Claude through decision points". A decision point is a place in the instructions where Claude determines which case applies and is sent to the matching set of steps. The editor would therefore state the choice as an explicit step, list the possible cases, and name the workflow to follow for each. The same reference describes a second pattern, the sequential workflow, for breaking complex tasks into clear steps in order.